A proactive loop, as the Claude Code team defines it, is triggered by an event or schedule with no human involved in real time. Each task exits when its goal is met, while the routine itself runs until the user turns it off. It is best for recurring streams of well-defined work such as bug reports, issue triage, migrations and dependency upgrades. Usage is managed by routing routines to smaller, faster models and using the most capable model for judgment calls.